**Q: Is there an official example I can read that shows raw audio and video capture on Linux, ideally with the sound setup and containers sorted out?**

Look at Zoom's Raw Recording Sample for the Meeting SDK on Linux, hosted on GitHub as zoom/meetingsdk-linux-raw-recording-sample (https://github.com/zoom/meetingsdk-linux-raw-recording-sample). The Zoom plugin's `meeting-sdk/linux` skill describes it as a traditional C++ approach that uses a `config.txt` file. It demonstrates three things that match your request: the complete raw data workflow, the setup of PulseAudio (which raw audio needs even in headless environments), and Docker support across multiple Linux distributions.